**Compliance API and Cowork transcripts**

The Compliance API is what an organization uses to retrieve the transcripts of Cowork sessions on request. Retrieving transcripts this way requires an Enterprise plan. It is a separate route from Cowork monitoring, which exports events through OpenTelemetry to the organization's collector and is available on both Team and Enterprise plans.